A privacy counsel gets a message from the security team saying that an outsider may have accessed company data. Nothing is confirmed, and his first question is whether a clock is already running for telling anyone.

The `/brief` skill in Anthropic's legal plugin has a rule for this in its incident mode. If the incident may involve a data breach, the skill tells Claude to flag the applicable notification deadlines, and it gives 72 hours for GDPR as its example. The condition is that a breach may be involved, so the flag does not wait for confirmation. The 72-hour figure is an example, and the instruction covers whichever deadlines apply. He runs `/brief incident` with a description of the event and reads "Immediate Legal Considerations", the section covering regulatory notification requirements. Qualified legal professionals should review the briefing, which is not legal advice.